The editor of an online magazine insists on seeing every post before the publishing agent sends it live through an MCP tool. The developer turned on server-side screening and told her that anything important would come to her.

That promise does not hold. In Claude Managed Agents (beta, header `managed-agents-2026-04-01`), the `auto` permission policy is not a human checkpoint. It pauses for approval only when the server reaches no determination. A call that the server allows is reviewed by nobody, and its effects might not be reversible. When a person must look at a tool's calls first, set `always_ask` on that tool:

```python
{
    "type": "mcp_toolset",
    "mcp_server_name": "cms",
    "default_config": {"permission_policy": {"type": "auto"}},
    "configs": [{"name": "publish_post", "permission_policy": {"type": "always_ask"}}],
}
```

In this Python entry, `publish_post` is the tool name that the MCP server reports, and `cms` matches a `name` in `mcp_servers`.